**Listing project collaborators in the Claude Compliance API**

The Claude Compliance API has an endpoint named "List project collaborators." It lists the users, groups, and organization-wide grants on a project. The call uses the HTTP GET method and this path:

```
GET /v1/compliance/apps/projects/{project_id}/collaborators
```

The path begins with the prefix `/v1/compliance/apps/projects`, continues with the `{project_id}` placeholder that identifies the project being asked about, and ends with `collaborators`. One request therefore concerns one project.

Three kinds of collaborator fall within what the endpoint lists: individual users, groups, and grants that apply across the organization. The listing is wider than a roster of individual people, since groups and organization-wide grants appear in it as well.

The response type for this endpoint is called `CollaboratorListResponse`. It is a union type, meaning a type whose value takes one of several alternative forms, called variants. Its definition reads:

```
CollaboratorListResponse = User or Group or Organization or OrganizationRole
```

There are four variants: `User`, `Group`, `Organization` and `OrganizationRole`. The count differs from the endpoint's description, which names three categories. `User` and `Group` share their names with two of those categories, while two separate variants, `Organization` and `OrganizationRole`, carry the word organization in their names.